**Claude Agent SDK quickstart: prerequisites**

The quickstart for the Claude Agent SDK, Anthropic's kit for building autonomous AI agents, has two prerequisites. The first is a language runtime: Node.js 18.14+ for the TypeScript SDK, or Python 3.10+ for the Python SDK. Only the runtime for the chosen language is needed. The second is an Anthropic account, and anyone who doesn't have one must sign up before starting.